**Q: Someone told me a Word .docx file is really just a zip with a different extension. True?**

Essentially, yes. The docx skill in Anthropic's claude-agent-sdk-demos repository, which instructs Claude on creating, editing and analyzing Word documents, describes a .docx file as "essentially a ZIP archive containing XML files and other resources that you can read or edit." Once the archive is unpacked, those parts are available as separate files. The main text, for example, is XML stored in `word/document.xml`, and embedded images are kept in `word/media/`. The skill's editing workflow relies on this structure: Claude unpacks the archive into a directory, changes the contents with a Python script, and packs the directory back into a .docx file.